When several teams each need to deploy their own piece of Claude Code policy, they can ship independent fragments that are merged in alphabetical order. The mechanism arrived in Claude Code 2.1.83 as a drop-in directory named `managed-settings.d/`, placed next to `managed-settings.json`. Anyone who does not want the `claude-cli://` protocol handler registered can block that step with another 2.1.83 addition, the setting called `disableDeepLinkRegistration`.